**Q: `required` and `init` compile fine for netstandard2.0 in the main `Anthropic` project, but not in the project I just added to the Anthropic C# SDK repo. What am I missing?**

Most likely a link to `Shims.cs`. In anthropics/anthropic-sdk-csharp, `required`, `init`, `[NotNullWhen]` and similar features compile on netstandard2.0 through that file, found at `src/Anthropic/Shims.cs`. The other packages pick these features up by compile-linking the file, that is, by including it in their own compilation. A project that doesn't link `Shims.cs` doesn't have them, so your new project needs that link too.